**Worked example: monthly cost of Claude code execution**

An organization uses the Claude API's code execution tool, a server-side tool in which Claude runs code in a sandboxed container on Anthropic's infrastructure, with no client-side execution. The team wants to estimate the tool's monthly charge.

The pricing has two branches. Used together with the web search or web fetch tools, code execution is free. In every other case, each organization receives 1,550 free hours per month, and time beyond that costs $0.05 per hour.

*Case A.* A reporting service uses code execution without either web tool and consumes 1,200 hours in a month. That total is under 1,550, so the tool charge is $0.

*Case B.* The service grows to 2,550 hours. Subtracting the allowance leaves 1,000 billable hours, and 1,000 × $0.05 is $50.

*Case C.* Two teams in the same organization each use 1,000 hours without web tools. The allowance belongs to the organization, so the combined 2,000 hours exceed it by 450, for a charge of $22.50.

*Case D.* A research assistant uses code execution along with web search. The code execution tool costs nothing for that use.

What these hours provide is an isolated container with one CPU, 5 GiB of memory and 5 GiB of disk space, running Python 3.11 with data science libraries already installed. Containers last for 30 days and can serve more than one request.